**Q: I'm writing an enum for the `status` of remote sessions from the Compliance API. Which values go in it, and should parsing fail on anything else?**

`status` is the session's lifecycle state, and five values are defined. Four of them, `active`, `paused`, `archived` and `failed`, are the states exposed by the product surface that owns the session. The fifth, `pending`, is a short transient state that List remote sessions (`GET /v1/compliance/apps/sessions/remote`) can return before any transcript content exists.

Don't make the parser strict. The field is a string, and a value you don't recognize should be handled as an unknown state, not raised as an error. Add a fallback member to your enum and let such sessions flow through the rest of your pipeline.